A community radio station drafts its show notes with a nightly shell script that calls Claude through the `ant` CLI and passes a flag to tune randomness. After the engineer installs CLI version 2.0.0, that flag no longer exists.

The upgrade changed the API version underneath the script. Earlier Anthropic SDK and CLI versions sent `anthropic-version: 2023-06-01` with every request. The new major versions send `2026-10-21`, and so do their Amazon Bedrock and Google Cloud clients. That version's breaking changes come along: removed parameters (`temperature`, `top_p`, `top_k`) and old field names are gone from SDK types and from CLI flags and output. The engineer deletes the flag and checks any field names the script parses.

One exception matters on Amazon Bedrock, where `2026-10-21` is available only for Claude 4.7 and later models. Calls to models numbered 4.6 or lower stay on their current SDK version.